Someone who wants Claude to find an Outlook message, check a calendar, or analyze a OneDrive file can do so by connecting their Microsoft account. SharePoint and Teams become reachable as well, but only when the connected account is a work or school account. The feature that provides this searching, analysis, and action is Claude's Microsoft 365 connector. On a work or school account, Claude acts on data only after an admin has turned on write tools.